**Q: How does the Claude Security plugin spot settings that contradict each other?**

A: The configuration interaction audit, stage 3 of the attack-surface-analysis skill in the Claude Security plugin for Claude Code, compares two sets of constraints.

Declared constraints are what configuration validation actually rejects, plus documented dependencies and exclusions.

Required constraints are collected from the code. Examples include a path guarded by one option that uses state initialized only under another, a feature that routes through a subsystem another option disables, and code turned off by one option that stays reachable because a different option controls dispatch.

Inconsistent combinations are the gap between the two: the code needs them excluded, yet the program accepts them with no error, warning or documented description.